**Why the later stages of LLM vulnerability scanning are kept separate**

Anthropic's guide "Using LLMs to secure source code" (May 27, 2026), which covers working with Claude Opus, describes a repeating loop of discovery, verification, triage and patching. Each stage has its own goal.

Discovery optimizes for recall: it should surface as many vulnerabilities as possible, including unlikely ones. Verification optimizes for precision: it should remove findings that cannot be exploited. Anthropic reports learning the hard way that these goals conflict inside one agent. When discovery agents were also asked to verify their findings, they self-censored and dropped true positives that a separate verification step would have confirmed.

The separation extends to the environment. The guide recommends running the verifier in a fresh container, with no shared filesystem or conversation history, because a verifier that sees the finder's reasoning may simply agree rather than test the claim. It receives two things: the proof of concept or written finding, and the codebase. With these it searches for mitigations the finder missed, such as upstream validation, auth gates, type constraints or unreachable code.

Triage asks a different question. Verification confirms that a finding is exploitable, and triage decides how urgently it should be patched. According to the guide, triage has become the bottleneck now that models can find a hundred candidates before lunch. Product engineers who receive too many duplicated or severity-inflated reports may stop reading them, and open source maintainers are especially exposed because reports reach them from many different users.

Patching closes the loop. Beyond fixing the bugs, it improves the threat model from verified findings, updating trust boundaries or components that need more scrutiny, and it feeds past findings into the next scan's context. Each cycle hardens the codebase and leaves the next scan better informed.